Once a primary owner turns off zero data retention for Claude Code, the organization's data retention settings govern how Claude Code content is kept. The Claude Compliance API logs that action by the primary owner in the tenant's activity feed, and the type name to look for is `org_claude_code_zero_data_retention_disabled`.

```http
GET /v1/compliance/activities?activity_types[]=org_claude_code_zero_data_retention_disabled
```